**Q: I made a Claude Tag channel rule for `inc-*` channels, and rules always beat the workspace setting, right? New sessions are still landing on our self-hosted environment.**

Usually a channel rule, which assigns an environment to Slack channels whose names match a pattern, does go ahead of the workspace or **Slack** page setting it's for. There's an exception: a rule never replaces a self-hosted environment that's limited to some members. When that restricted environment is the workspace's or **Slack** page's setting that a matching channel would otherwise use, Claude Tag skips the rule and starts new sessions on the self-hosted environment. Check whether your workspace's environment is limited to certain members, since that would explain the behavior in your `inc-*` channels.